**A vendor's API is unreachable from Slack**

Hiroshi runs IT for an online retailer. A buyer asked Claude in a Slack channel to pull stock levels from a supplier's HTTP API, and the request was blocked.

Claude Tag sends such requests through Agent Proxy, the network boundary around the sandbox where Claude works. It checks the destination of each outbound request it receives against three allow layers:

1. A credential's rule, meaning its allowed websites
2. Allowed domain entries
3. The network access setting of the environment the sessions run on

A request goes through if any one layer allows it and no blocked domain stops it. A host that none of them allows is blocked, and Claude names that host in the thread so an admin can add it. Hiroshi needs to allow the supplier's host in just one layer. GitHub API requests and git operations aren't checked against these layers.